Query self-improvement is a loop described in the Claude Cookbook's Text to SQL guide (September 23, 2024), whose Python notebook uses the model `claude-sonnet-5-5`. The SQL that Claude generates is executed, and when execution fails, Claude is asked to analyze the error and rewrite the query. The guide credits the loop with three benefits: catching SQL syntax errors and other execution issues, refining the output iteratively, and raising the likelihood of a valid, executable query.